Arjun is building an agent that migrates customer records between two web apps. He must write instructions for condensing its history and isn't sure what the condensed version has to contain.

Anthropic's example summarization prompt `COMPACT_PROMPT`, from "Best practices for computer and browser use with Claude" (May 13, 2026), asks for a summary that replaces the conversation history and captures everything needed to continue without re-reading it. It opens:

```
Your task is to create a detailed summary of this conversation that
will REPLACE the conversation history. The agent will continue working with only this
summary and a few recent screenshots as context.
```

Eight sections are required: User Instructions, Task Template (if the workflow is repeatable), Constraints and Rules, Actions Taken, Errors and Fixes, Progress Tracking, Current State, and Next Step.